**The `fetch` container log and the `assigned session` line**

The `fetch` container's log shows which session a sandbox pod belongs to on self-hosted Claude Managed Agents on Kubernetes. List the sandbox pods and their nodes, then search the log of each `Terminating` pod, using the pod's name:

```bash
kubectl -n cma get pods -l anthropic.com/role=sandbox -o wide
kubectl -n cma logs cma-sandbox-x7k2p -c fetch \
  | grep "assigned session"
```

If nothing prints, add `--previous` after `fetch`. Treat a pod that still shows no session ID as your session's.